While a Claude finetuning job is training on Amazon Bedrock, you can check where it stands from Python using the name you gave it at launch. The lookup belongs to the `boto3` client for the `bedrock` service, the same client that created the job. In the Claude Cookbook tutorial on Claude 3 Haiku finetuning, dated August 2024, the method is `get_model_customization_job`:

```python
# Check for the job status
status = bedrock.get_model_customization_job(jobIdentifier=job_name)["status"]
```